**Which skill covers which area of product work**

Requirements documents and user stories fall under `feature-spec`, while prioritization and roadmap formats belong to `roadmap-management`. Update templates by audience sit in `stakeholder-comms`, thematic analysis and personas in `user-research-synthesis`, and feature comparison matrices in `competitive-analysis`. Goal setting and dashboard design are part of `metrics-tracking`, and brainstorming modes are part of `product-brainstorming`. Together these are the seven skills bundled in Anthropic's Product Management plugin, which is designed primarily for Cowork and also works in Claude Code.